A consultancy builds the same warehouse-inventory assistant for several clients. One client buys through AWS, another through Google Cloud, and a third through Microsoft. The assistant needs Claude to call a hosted stock-lookup tool server, and the lead developer worries that he will have to write his own relay for each cloud.

Claude Platform's MCP connector connects the Messages API straight to remote Model Context Protocol (MCP) servers, with no separate MCP client to build. It is available on four platforms, in beta on each:

- Claude API
- Claude Platform on AWS
- Claude Models on Google Cloud (Anthropic managed)
- Microsoft Foundry

The lead developer checks each client's offering against these exact names. On a listed platform, Messages API requests carry the server in `mcp_servers` and a matching `mcp_toolset` in `tools`.